Priya is a solo agent who spends most afternoons at showings. New inquiries arrive while she is driving, her contact records fall out of date, and by evening she has a long list of names and no idea where to begin dialing.

The Zapier for Real Estate plugin in the Claude marketplace lists abilities that match these problems. According to its listing, it can find and update contacts, add notes and tasks, text new leads within minutes and rank who to call first. For Priya, the texting addresses inquiries that come in during a showing, the contact updates, notes and tasks address her stale records, and the ranking gives her evening call list an order. The listing says that the plugin works leads and deals in Follow Up Boss, kvCORE and Lofty.